A support-ticket platform sends some Claude requests to US-only infrastructure and lets the rest run anywhere. To explain the monthly bill, the developer logs the location of every call to a spreadsheet and tallies tokens by hand.

The Usage and Cost Analytics API on Claude Platform can track usage and costs by inference geo, the geography where model inference runs. That geography is chosen with the data residency parameter `inference_geo`, whose values are `"us"` and `"global"`.

The split matters because the two values are priced differently. On Claude 4.6 and later models, `inference_geo: "us"` costs 1.1x the standard rate across input tokens, output tokens, cache writes and cache reads, while `"global"` uses standard pricing. Viewing usage and costs by inference geo through the Usage and Cost Analytics API shows the developer how much of the ticket traffic falls under each value.